Elena, a site reliability engineer, changed which model reviews Claude's unattended commands and wants proof that the change worked before she recommends it to her team.

Her setting is `CLAUDE_CODE_AUTO_MODE_MODEL` (Claude Code v2.1.302 or later), which picks the classifier model that reviews actions in auto mode. The debug log records which model the classifier used. From her shell, she starts an auto mode session with `--debug-file`:

```bash
claude --permission-mode auto --debug-file classifier-debug.log
```

The classifier needs a command to review, so she has Claude run `curl https://example.com`. She then searches `classifier-debug.log` for `classifier_request_started` and reads the value after `model=`. Her own model there means the variable took effect. A different model, or no such line at all, calls for further checks in the log or in `/status`.